**Staff keep picking the wrong Google account**

A university help desk technician gets the same ticket every week. Researchers open Claude Desktop, reach Google's account picker while signing in to Vertex AI, and choose their personal account instead of the university one. The university's accounts are federated to a third-party identity provider, and the technician has been emailing screenshots that show which entry to click.

A managed configuration key handles this. Claude Desktop v1.12603.1 (2026-06-11) added `inferenceVertexOAuthLoginHint` for third-party (3P) deployments. It pre-fills the Google account chooser during Vertex AI sign-in, so that users in organizations federated to a third-party identity provider land on the right account automatically.

The technician asks the deployment's administrator to set `inferenceVertexOAuthLoginHint` in the managed configuration. The researchers need v1.12603.1 or later, the version in which the key first appeared.